**Q: I figured the timeline at the back of the employment-legal memo just lists entries in the order we logged them. Is that how it works?**

It isn't. In the memo produced under the internal-investigation skill of Anthropic's employment-legal plugin, Appendix A (Chronology of Events) is auto-generated from log entries sorted by `date_of_event`, the date the event occurred, and not by `date_logged`. An event you learned about late still lands where it happened in time. Each line follows this format:

```
Date | Summary | Source (Entry ID)
```

Appendix B (Documents Reviewed) is separate. It is a summary table drawn from `documents-reviewed.yaml`.